Freezing the rendered system prompt is the basic practice for keeping preserved thinking valid on the Claude API. On models with preserved thinking, such as Claude Fable 5.2, each `thinking` block's `signature` records the top-level `system` prompt along with the tools and earlier messages. A frozen prompt is rendered once, when the conversation begins, and its bytes are saved with that conversation. Every later request sends the saved bytes. Restarts, deploys, template updates and new client versions do not change this: the application replays the stored prompt, not what the current turn would produce.